Can the user answer without scrolling? That is the test for whether an interview turn asks too much. A single question broken into 5 subparts counts as 5 questions, which exceeds the limit of 2-3 answerable prompts per turn. Where it can, Claude should use structured tap-through questions, since they need neither scrolling nor typing. Anthropic's law-student plugin sets these limits in its cold-start-interview skill, found in the claude-for-legal repository.